A finance director reviewing a proposed company-wide AI rollout asks a planning question: once everyone has access, is the project over?

Brainlabs CTO Ben Vincent did not think so about his own media agency. In Anthropic's case study, Brainlabs had put Claude Cowork, where staff hand recurring tasks to Claude, in front of about 1,000 employees. They had authored roughly 400 skills, automations for repeatable work, and Managed Agents triggered Claude inside Notion when work changed state. Vincent regarded all of this as the foundation, not the finish line.

"I think it's going to go so far beyond where we are now," he said. His prediction was that Brainlabs would have "a bunch of agents hosted in a variety of places," and that these would expand the team's capabilities for the deep strategic work that grows its clients' businesses.